The **Linked account** choice, made while creating a Developer API key in the Claude Console, maps to key types as follows:

| Linked account | Key type | Use |
| --- | --- | --- |
| Yourself | Personal key | A tool that only you run |
| A service account | Service account key | A shared or unattended workload |
| **Not linked** | Workspace key (legacy) | Not for new integrations |

A Developer API key is the secret sent with requests to Claude, and its type determines who it acts as, where it works, and when it stops working.